**Q: How do I lay out sample dialogues inside a prompt string for a Claude support chatbot? I'd like a concrete format to copy.**

Anthropic's Acme Insurance example for the Claude API puts them all in one Python string named `EXAMPLES`. It starts with a single introductory sentence, then encloses each exchange in a numbered tag pair, running from `<example 1>` to `<example 5>`. `H:` labels what the customer says and `A:` labels the assistant's reply. An excerpt:

```python
EXAMPLES = """
Here are a few examples of how you can interact with customers:

<example 2>
H: Hi, what are your business hours?

A: Our business hours are Monday to Friday, 9 AM to 5 PM EST.
If you have any questions or need assistance, feel free to reach out during those times.
How else can I assist you today?
</example 2>
"""
```

The closing tag repeats the number.